**Stating your part and supplying the RFC template**

Two inputs shape a design doc drafted in Claude Cowork. The first is a statement of which parts the author will write, such as "I'll fill in the parts only I know." Claude then handles structure and lookup, and the author spends time on the actual judgment call. The second is the team's RFC template, its outline for design proposals. With the template to follow, Claude's output uses the team's sections and headings, so reviewers see the structure they expect.